**Decision guide: who runs the agents, and who pays for Claude usage**

Two Claude Platform launches from November 2026 move a responsibility to a different party. Self-hosted Claude Managed Agents changes who operates the agent service. Linked billing changes who pays for the Claude usage in an app.

**Do you want the entire agent service on your own infrastructure?** Choose self-hosted Claude Managed Agents, launched on November 12, 2026. It goes further than self-hosted sandboxes: you run the whole Managed Agents service, and agents, sessions, and session history are stored on your infrastructure. The server sends model requests to a provider that you pick, with Anthropic as the default. To get access, contact your Anthropic account team.

**Do you want customers to pay for the Claude usage in your app?** Choose Linked billing, which launched in beta on November 17, 2026 and uses the `user-profiles-billing-2026-10-01` beta header. A customer links their own Claude organization, and from then on you set `billing_policy` on each `/v1/messages` or `/v1/chat/completions` request to select the payer.

**Does the customer qualify for Linked billing?** It works for customers whose organization pays Anthropic directly for API usage. Confirm this before you offer it. Customers keep control in the Claude Console, where they can cap spending for your app or unlink it.

| Question | Self-hosted Claude Managed Agents | Linked billing |
|---|---|---|
| What moves? | The service and its stored agents, sessions, and history | Payment for Claude usage in your app |
| Where does it move? | To your infrastructure | To the customer's Claude organization |
| What do you choose? | The provider for model requests | The payer, per request |
| How do you start? | Through your Anthropic account team | With the beta header and a linked customer |